**Seeing what extra spending buys in Claude API latency**

Reporting only a faster, more expensive configuration hides what the other changes accomplished. To separate the two, find the best setup that costs no more than the Claude API workload costs today, and place it next to the best setup that fits the cost limit. The distance between them is the return on the added dollars. These side-by-side results lead the report once any paid change has been measured.